The lead-finder skill, which builds prospect lists in Anthropic's Small Business plugin, names "the five-hundred-row list" as a failure. A huge list transfers the qualification work back to the owner, who opens it, cannot tell where to start, and never opens it again. The skill tells Claude to deliver forty to sixty rows, each with a reason to call, sorted by score, and to say what was cut and why. Its example of that disclosure reads:

```
47 companies met the bar; 61 more were found and cut for weak fit.
```